**Q: I've built plenty of DCFs and usually cross-check terminal value two ways. My impression is that the `creating-financial-models` cookbook skill only does perpetuity growth. Is that so?**

No, it handles both methods. The discounted cash flow (DCF) capability of `creating-financial-models`, a custom skill in Anthropic's claude-cookbooks repository, calculates terminal value with the perpetuity growth method and with the exit multiple method. Beyond terminal value, the skill builds complete DCF models with multiple growth scenarios and determines the weighted average cost of capital, or WACC. It then generates two kinds of valuation: enterprise value and equity value. One of the skill's example requests for this capability is "Build a DCF model for this technology company using the attached financials".